Would changing Bedrock platforms unlock traces of Claude's Managed Agents sessions? It would not, because neither platform lists Managed Agents for OpenTelemetry, the vendor-neutral standard behind Claude's traces. The change would not cost any listed coverage either: Messages API requests stay traceable on all models before and after. In terms of which APIs have OpenTelemetry support, Amazon Bedrock and Amazon Bedrock (bedrock-runtime) are the same.